Suppose you saved a signed checkpoint of your Access Transparency log when its tree size was 1180, and you now want proof that the current log extends it. Pass that size as `from`, authenticate with the same key you use for the Activity Feed, and call the Compliance API's beta transparency log consistency proof endpoint from the shell:

```bash
curl --fail-with-body -sS -G \
  "https://api.anthropic.com/v1/compliance/transparency_log/consistency" \
  --data-urlencode "from=1180" \
  -H "x-api-key: $ANTHROPIC_COMPLIANCE_ACCESS_KEY" \
  -H "anthropic-version: 2026-10-21"
```